Oskar built a recipe-suggestion app on the Claude API and tops up his balance by hand. He fears that the app will stop when he forgets, yet he also dislikes the idea of a bug running up his card. His organization has standard rate limits.

Auto-reload fits his case. On the Billing page of the Claude Console, at platform.claude.com/settings/billing, he turns it on and sets a threshold; at that threshold, the account automatically charges the card on file to replenish usage credits. The limits deserve careful thought, because they do two jobs. They keep the service running without interruption, and they also serve as a safeguard against unexpectedly high usage caused by a leaked API key or a mistake in his code. Organizations with custom rate limits follow different advice: spend limits and workspace rate limits.